**Q: Got an access token back from `auth.claude.com`, but no refresh token. Doesn't OAuth always hand out both?**

Not in Claude Platform OAuth. `auth.claude.com` returns an access token for a connection (the record of a link to your app), and the refresh token comes back with `offline_access`. If your response has only the access token, check whether `offline_access` was part of the request.

The phrase "the connection's OAuth tokens" means this pair: the access token, plus the refresh token issued with `offline_access`. The client assertion, a short-lived JWT that your own identity provider signs to authenticate your app, is a separate credential and isn't one of them. Claude Platform OAuth is a Beta Service, so endpoints, parameters, and behavior can change.